Two monitoring needs in Claude Managed Agents map to two features. A chat interface that wants to display the agent's response text during generation can read live previews from the session event stream, and those previews are event deltas. A server that wants to learn of events in its Managed Agents resources, such as a session changing status, can receive notifications at its HTTPS endpoint, and those notifications are webhooks.